`health.check_interval` overrides the default 60-second spacing between credential checks on a self-hosted Claude Managed Agents server. The checks happen when the Claude API is the inference provider, meaning the service that answers model calls: the server asks the Claude API whether its credential for model calls is valid, first at startup and then repeatedly. No inference runs during a check, and the session, agent, and environment ID headers are not attached.